Lena's support desk sends simple tickets to Claude Haiku 4.5 and difficult ones to Claude Opus 4.5. She wants both models to reason before replying, and she planned one shared configuration that lets the model decide how much to think and adds a dial for how hard it works.

That configuration describes adaptive thinking plus effort, and neither model supports adaptive thinking. Claude Opus 4.5 and Claude Haiku 4.5 support extended thinking: thinking type `"enabled"` with a fixed budget in `budget_tokens`. The setting is deprecated, but it is the one to use where adaptive thinking isn't available.

The two models differ on effort. Claude Opus 4.5 supports effort together with the thinking budget, so the hard-ticket path can set both. Claude Haiku 4.5 has no effort support, so Lena's simple-ticket path sets `budget_tokens` and leaves effort out.